`inference.metadata.user_id` is a setting of the self-hosted Claude Managed Agents server. It replaces the label `cma-server` with an identifier that you choose, sent in the request body as `metadata.user_id`. The setting applies where the server sends that field: on calls to the Claude API, to Microsoft Foundry, and to a model gateway that accepts the same requests as the Claude API.